**I'm new to Claude Code. If I switch mid-conversation to a model with a smaller context window and my chat doesn't fit, I assume the new model has to shrink it down itself?**

It's the previous model that does this work. A context window is the amount of conversation a model can hold at once, and Claude Code 2.1.301 improved what happens when you move to a model with a smaller one. If the conversation is too long for the new model, the previous model summarizes it first. The summarizing step described in the 2.1.301 changelog applies to that case: a switch to a smaller context window with a conversation that exceeds it.